**Setting thinking depth without a token budget**

A developer who used to control Claude Sonnet 4.6's thinking depth with `thinking={"type": "enabled", "budget_tokens": 10000}` (extended thinking) needs a different control after migrating. Depth moves out of the `thinking` object and into a separate argument of the Messages API call, as this Python SDK code shows:

```python
client = anthropic.Anthropic()

response = client.messages.create(
    model="claude-sonnet-4-6",
    max_tokens=16000,
    thinking={"type": "adaptive"},
    output_config={"effort": "high"},
    messages=[{"role": "user", "content": "What is 25% off $120?"}],
)
```

The budget field is gone, and the type now reads `"adaptive"`. This mode is adaptive thinking, and its depth control is `output_config.effort`.